A request hook for Claude Code's self-hosted Agent Proxy, the `request` executable that can block or answer requests, is tested by piping a sample request into it. Do this after you have installed and read the hook, and before the proxy starts with it. Run the command as the proxy's account, with both `CLAUDE_AGENT_PROXY_*` variables set, and replace `<hooks folder>` with the path of the folder where the hook is installed:

```sh
printf '%s\r\n' 'GET https://git.example.com:443/ HTTP/1.1' 'Host: git.example.com' '' | env -i PATH=/usr/local/bin:/usr/bin:/bin CLAUDE_AGENT_PROXY_REQUEST_ID=0 CLAUDE_AGENT_PROXY_BODY_TRUNCATED=0 <hooks folder>/request
```